`@anthropic-ai/bedrock-sdk`, Anthropic's TypeScript SDK for Amazon Bedrock, changed its model coverage in several releases. Version 0.24.0 (2025-08-05) removed older deprecated models. Version 0.30.0 (2026-06-05) marked Claude Opus 4.1 as deprecated. Version 0.34.0 (2026-09-28) added the model `claude-sonnet-5-5`, which was the only feature listed for that release.